**Q: Project ID or project number, surely they're interchangeable? My script sends `acme-claude-storage` to Claude's Admin API when it registers our bucket.**

They aren't interchangeable here. When you register a Google Cloud bucket for customer-owned storage in Enterprise Frontier Safeguards (beta), `provider_config.project_number` must hold the Google Cloud project's number, and Anthropic refuses a project ID such as `acme-claude-storage`. Send the number as a string, in quotes, and set `provider_config.type` to `gcp`. In Python, the argument looks like this:

```python
provider_config={
    "type": "gcp",
    "project_number": "123456789012",
    "bucket_name": "acme-claude-retention",
    "region": "us-east5",
},
```

The request creates an External Storage, Anthropic's record of the bucket. Your project ID does get used later: you enter it in the Claude Console when downloading the Terraform file, and it becomes the `project_id` variable of `terraform apply`.